**Design note: connecting a Claude Managed Agent to GitHub over MCP (Ruby SDK)**

An MCP server supplies an agent with external tools. In Managed Agents the setup is split across two objects: the agent says which server it uses, and the session brings the credentials.

**On the agent.** `mcp_servers` declares each server with a `type` of `"url"`, a `name` and a `url`. A matching `mcp_toolset` entry goes in `tools`, and its `mcp_server_name` repeats the server's `name`.

```ruby
agent = client.beta.agents.create(
  name: "GitHub Assistant",
  model: :"claude-opus-5-6",
  mcp_servers: [
    {type: "url", name: "github", url: "https://api.githubcopilot.com/mcp/"}
  ],
  tools: [
    {
      type: "agent_toolset_20260401",
      default_config: {permission_policy: {type: "auto"}},
      configs: [
        {name: "web_fetch", enabled: false},
        {name: "web_search", enabled: false}
      ]
    },
    {type: "mcp_toolset", mcp_server_name: "github"}
  ]
)
```

The `tools` array here holds two toolsets side by side. The first is the agent toolset, `agent_toolset_20260401`, whose `default_config` makes `auto` the default permission policy and whose `configs` disable `web_fetch` and `web_search`. The second is the GitHub server's toolset.

**On the session.** The server declaration above carries no token. Authentication belongs in a vault, a store of credentials for MCP server URLs, and the session attaches vaults through `vault_ids`.

```ruby
session = client.beta.sessions.create(
  agent: {type: "agent", id: agent.id, version: agent.version},
  environment_id: environment.id,
  async_tools: {type: "enabled"},
  vault_ids: [vault.id]
)
```

This call refers to the agent with the typed hash form, which gives its ID and version. `vault_ids` is an array, so a session can attach one vault or several.